# Briefing: whom the Claude Tag gateway sample trusts

The repository anthropics/claude-tag-wif-gateway-sample is sample code, not maintained and not a supported product, for a gateway that receives Claude Tag identity tokens. These points matter when reviewing a deployment adapted from it.

**Issuers.** Out of the box the only accepted issuer is `https://identity.anthropic.com/agents`. The environment can change that: `CLAUDE_TAG_ISSUER` names a different issuer, while `CLAUDE_TAG_ISSUERS` takes a comma-separated list of all issuers to accept and overrides the singular variable. In a Docker deployment, look for `-e CLAUDE_TAG_ISSUERS=...` on the `docker run` line.

**The minimum subject check.** Where exact agent subjects cannot be pinned, the README says to require your organization at least. That means the opt-in `organization_principals` entry, which demands the organization's prefix on `sub`, or a check of `iss` combined with the `tenant` claim, the organization ID. Only the first is built in, as the sample leaves the `tenant` check unimplemented.

**Other organizations.** A token for another organization's agent does not match the organization prefix and is rejected with 403, the behavior that the connection check's wrong-subject probe tests.

**The control agent.** The connection check uses a reserved control agent. Organization entries never match it, so it cannot inherit the organization's services, and its exact pin has to be kept.

**Channel mappings.** A mapping on the `slack_channel_id` claim ships commented out under `channel_principals`. It is possible because a custom endpoint verifies the full token and may authorize on any claim, yet it is the weakest choice, checking neither agent nor organization, and the subject checks are preferred. The claim exists only when Claude acts in one Slack channel, so workspace-wide tokens lack it and match no such entry.